# Glossary: terms for what Claude streams before the answer is done

**Thinking phase.** The stretch of a Claude API response in which the model thinks before writing its final text. In a streamed response it can amount to seconds with nothing on screen.

**`display` field.** A field on the thinking configuration of a request. It selects what is streamed during thinking, from three kinds of output: nothing readable, a readable summary, or short progress notes. Accepted values, defaults and model support should be checked against the current thinking documentation.

**Nothing readable.** The `display` choice to reach for when the final text should begin as early as possible. It is not a way to think less: the model does all of its thinking, and only the text that follows may start sooner.

**Readable summary.** The `display` choice intended for a chat UI. Its usefulness as a filler varies by model. Some models deliver the summary only after thinking has ended, in which case the user sits through the same silence as before.

**Progress notes.** Brief notes that a model writes between tool calls, streamed through the `display` field. They fit an agent UI, where the user follows a series of tool calls. Only some Claude models produce them.

**Eager input streaming** (also *fine-grained tool streaming*). A feature for user-defined tools that take long inputs. The application receives the input while the model is still writing it and can show it as it grows. Two cautions apply: the input may turn out to be invalid JSON, which has to be dealt with before the tool runs, and anything shown early should be confined to actions that can be undone.